Passing one safeguard on the Claude API does not mean passing the other. A request may leave earlier thinking blocks valid and still lose its prompt cache. Changing top-level `effort` between requests shows this: the preserved-thinking check (which binds thinking blocks to their originating conversation on the models that run it) does not look at `effort`, yet the cache should be assumed to restart. Assume a restart after a `thinking` change as well. Besides `effort`, the elements outside the check are `cache_control` markers, `max_tokens` and `tool_choice`.